**The `server-side-fallback-2026-07-01` header when restarting a thread**

`server-side-fallback-2026-07-01` is the beta header to keep on the new create request that follows a fallback model's response on a Claude API message thread (beta). Because the API didn't store that turn, the create request carries the full conversation, including the fallback model's response and your next message. Inspect the reply as before: check `stop_reason` for `"refusal"` or `"schema_enforcement_failed"`, then look for a `fallback_message` entry in `usage.iterations`. Once a reply has no such entry, continue the new thread from its `id`.